**Once the social-content-engine skill gives me a CSV of posts, they're effectively live on those dates, right?**

No. In the worked example for the social-content-engine skill (part of Anthropic's small-business plugin in the knowledge-work-plugins repository), Claude hands the owner of a made-up HVAC company a CSV to import into Buffer or Later, and attaches two warnings:

```
Two things to know before you import:
  - The Jul 8 Facebook row reuses the Instagram image, cropped to 1200×630
  - Nothing publishes until you import it and hit schedule
```

So the file by itself posts nothing; the owner has to import it and schedule it. The first warning matters too: Claude points out the row that borrows another channel's image in a different crop, so the owner knows about the reuse before importing.